Before signing a contract, a freelance developer named Mei needs to tell a language school what must be in place to add live conversation practice to its iPhone app. The school assumes that all the work happens on the phone.

According to the iOS Video SDK skill in the Zoom plugin, a partner-built Claude plugin in Anthropic's knowledge-work-plugins repository, a Zoom Video SDK iOS app has three prerequisites. It needs an iOS project with Video SDK binary integration, a backend service for token generation, and permissions handling for camera and mic.

The second item corrects the school's assumption. The app joins each session with a short-lived token that the backend generates, and the skill says to keep the SDK key and secret on the backend only. Mei therefore scopes three pieces of work: the SDK binary in the project, a token service, and the camera and microphone permission flow.